**Auditing past action runs**

To learn when a one-click Action ran in the Claude Agent SDK email-agent demo, with which inputs and how long it took, look in `.logs/actions/`. A record there gives the `timestamp`, `instanceId`, `templateId`, `sessionId`, `params` and `result`, along with `duration`, a number measured in milliseconds. It may also include an `error` string, the only optional field. The TypeScript interface describing this audit-trail record is `ActionLogEntry`.